**Our TypeScript worker loses its Claude Managed Agents event stream on every deploy. Is hand-rolled reconnection the only option?**

It's one of two. For production Claude Managed Agents (beta) clients written in Python, TypeScript, or Go, the SDK offers tool runners, which reconnect for you. They are worth considering in place of a hand-written loop over the session's event stream, since a simple loop doesn't handle dropped streams or restarts.

Writing the reconnection logic yourself is also possible. If you take that route, remember that a stream delivers only the events emitted after it opens. On reconnecting to a paused session, `stop_reason.event_ids` on the latest `session.status_idle` event lists the calls to answer, though that list can be incomplete in a session with async tools.